**What am I supposed to have in hand after Step 2 of Anthropic's AI-native SDLC path?**

One bottleneck, with an owner and a baseline. Step 2 of "The path to an AI-native SDLC: where and how to start" (December 17, 2026) is called "Find your bottleneck." You map the path from idea to production for the work your team produces, then gather data from the last one to three months at each stage of the software development lifecycle. The stage with the longest wait is the one you pick. Before moving on, make sure it has a willing owner with time reserved each week.